Samir's team has three internal apps that use Claude, and each one has its own hand-written glue code for reaching the same ticket system and the same document store. Any change means editing three places.

The Model Context Protocol (MCP) fits this situation: it is the protocol for building modular AI applications, with servers and clients that provide standardized tool and resource integration. To learn it, Samir can take the "Model Context Protocol" section of the Claude Academy course "Building with the Claude API." That section teaches how to define custom tools and resources, how to implement MCP servers and MCP clients, and how to handle the full integration lifecycle. Both sides matter to him, since his team owns the systems being connected and the apps connecting to them.

The course assumes Python proficiency and is marked as retiring soon.